**The stateful research agent in the Claude Cookbook tutorial "The one-liner research agent"**

The stateful agent in this tutorial is a `ClaudeSDKClient` from the Claude Agent SDK for Python, configured as follows:

```python
from claude_agent_sdk import ClaudeAgentOptions, ClaudeSDKClient

MODEL = "claude-opus-5-5"

async with ClaudeSDKClient(
    options=ClaudeAgentOptions(
        model=MODEL,
        cwd="research_agent",
        system_prompt=RESEARCH_SYSTEM_PROMPT,
        allowed_tools=["WebSearch", "Read"],
        max_buffer_size=10 * 1024 * 1024,
        setting_sources=[],
    )
) as research_agent:
    ...
```

`RESEARCH_SYSTEM_PROMPT` is a string that asks for source URLs as markdown-link citations. The configuration joins three improvements over a single stateless call: conversation memory from the client, citation rules from the system prompt, and multimodal analysis from the `Read` tool with a 10MB buffer.